**We have a top-level `skills/` folder, plus a `.claude/skills` inside our `packages/api` directory. Claude Managed Agents lists neither as available. Doesn't it search the whole repo?**

No, the search is narrow. At session start, Managed Agents (beta) scans one place in a mounted GitHub repository: the `.claude/skills` directory at the root. Your `skills/` folder is outside `.claude`, so it is missed. The `.claude/skills` inside the package subdirectory is not discoverable either, with one exception: those skills can still surface when the agent reads files under that subtree. For discovery at startup, move each skill to `.claude/skills/<skill-name>/SKILL.md` at the root and start a new session. Repository skills need a cloud sandbox and a repository you trust, because they load unreviewed.